A 400 error after defining a tool mid-conversation on the Claude API can come from a name collision across tool types. Changing the description or schema of a same-name tool is permitted and replaces the tool from that message on, but giving an existing name to another type of tool is rejected. This rule belongs to tool changes by value, the beta enabled by the `inline-tools-2026-09-15` header.